Anthropic's guide "The AI investment firm" says exact calculations run as code. It names limit checks, fee calculations and reconciliations, which run as deterministic code, meaning code that gives the same result for the same inputs. Such code can be tested and audited. Claude's role in this arrangement has three parts: it writes the code, it writes the tests, and it explains what the code flags.